The Meeting.ai connector for Claude, which lets users record, read, and share meeting notes with Claude, has ten meeting tools. Each name starts with the prefix `meetings_`, and together they form the largest group among the connector's 17 tools. In alphabetical order they are:

```
meetings_create
meetings_export
meetings_notes
meetings_search
meetings_share
meetings_stop
meetings_tag
meetings_transcript
meetings_transcript_search
meetings_update_notes
```